**Plan review: corrections to a draft EFS rollout**

A platform team circulated a draft plan for Enterprise Frontier Safeguards (EFS), Anthropic's beta program. The reviewer's comments follow each quoted line.

> "We will switch EFS on next week."

Anthropic must approve a company before it can turn EFS on. On Claude Platform, Claude Platform on AWS and Claude Models on Google Cloud (Anthropic managed), the application goes through the Verification Portal, Anthropic's site for applying to programs, and review can take several weeks. The program is for established organizations that can be verified from public records.

> "An engineer will apply from a personal account."

Individual accounts cannot apply on Claude Platform. The applicant signs in with a work email on the company domain and holds Organization Admin in the applying organization and in each one already linked to it in the portal.

> "The same permissions work on every cloud."

They differ. Claude Platform on AWS calls for the Claude Console's Admin role, chosen at sign-in from the AWS Console. Claude Models on Google Cloud (Anthropic managed) calls for `roles/claude.admin` on the project whose Claude organization applies. Each also needs Organization Admin in every Claude organization already linked in the portal.

> "Enterprise Data Controls needs a second application."

On Claude Platform, the EFS application includes it. Organizations that already have Legacy zero data retention also get coverage for the data retention exemption for Covered Models, the models that require data retention.

> "Our vendor asked us to apply, so we will use the standard form."

A vendor's request means following the process for applying from the vendor's link.